While wiring Zoom meetings into an Unreal project, a game developer finds that the wrapper's documentation describes one thing, the downloaded package contains another, and the API reference says something else again. He wonders whether to note it or move on.

The typical flow in the "Native Meeting SDK Multi-Platform Delivery" use case, part of the partner-built Zoom plugin for Claude, ends with this task. Its fifth and last step is: "Track contradictions between wrapper docs, package artifacts, and API references." It follows four earlier steps, namely standardizing signing and role policy, validating the default UI baseline, adding custom UI after parity, and maintaining a version matrix with upgrade checks. The flow aims for consistent behavior across Android, iOS, macOS and Unreal, so the developer records each mismatch among those three kinds of material as he finds it.